Months ago Henrik, a platform engineer, set an environment variable to `0` so that his developers' coding sessions would stop sending session details to the model provider when Claude acted unattended. He assumes the variable will keep doing that job indefinitely.

It won't. The variable is `CLAUDE_CODE_AUTO_MODE_SERVER`, and his team runs Code sessions in Auto mode in Claude Desktop on 3P. Each request for an Auto mode review describes the session to the provider, with details such as folder paths and a user name. Claude Code's built-in safety check ends on February 16, 2027, at 10 AM Pacific Time (18:00 UTC), and after that, sessions ask the provider for the review even if the variable is `0`. Because Henrik relies on the variable, he should turn off **Allow Auto mode** (`autoModeEnabled`) before the check ends. Auto mode disappears once each user quits and reopens Claude Desktop.